**Q: I'm new to the Claude for Manufacturing plugin. When `rfq-to-quote` walks through its steps, how does Claude know whose instructions to follow at each point?**

The `rfq-to-quote` skill tells Claude to load the SKILL.md instruction file of the member skill responsible for a step before running that step. Steps 1 to 5 use `../customer-inquiry-intake/SKILL.md`, and so does step 2 on return, when the customer's answers re-enter the paused chain. Step 6 uses `../data-consolidate/SKILL.md` for routings, actuals and the backflush check. Steps 9 to 11 use `../quote-build/SKILL.md`. The skill's stated reason is that a chain pricing from memory of its members drops the rules that make the price defensible: the ladder, the default variance threshold and the outbound check.